Suppose a weather tool written in C# loses its HTTP connection, and you want both a log entry and a clear message for Claude. The Claude API's C# SDK tool runner (the beta helper that runs tools on Claude's request) never hands you the tool result ahead of sending it, so both jobs happen inside the `Run` delegate. Catch the failure there, record it, and throw `BetaToolError` with your own wording. `CallExternalWeatherService` below stands for your own function.

```csharp
Run = async (toolUse, cancellationToken) =>
{
    try
    {
        return await CallExternalWeatherService(
            toolUse.Input["location"].GetString()!,
            cancellationToken
        );
    }
    catch (HttpRequestException ex)
    {
        // Log ex here.
        throw new BetaToolError($"Weather service unavailable: {ex.Message}");
    }
},
```